The resume request for a paused advisor turn on the Claude API is the previous request plus one assistant message. After `stop_reason: "pause_turn"` with a pending call to the beta advisor tool (an executor model's unanswered request to the advisor model), append the assistant content unchanged, keeping the `server_tool_use` block. Resend with the same advisor tool and the `advisor-tool-2026-03-01` header. No user message or `tool_result` block is needed. Omitting the tool returns a 400 `invalid_request_error`, since the pending block has no tool definition to run against. Requests that enable Resumable Messages (beta) continue with a resumption token.